# Troubleshooting: an MCP server's own requests to the client after moving to 2026-07-28

**Symptom.** A Model Context Protocol (MCP) server used to send `elicitation/create` to the client as a separate request while it handled `tools/call`. It now targets the 2026-07-28 specification, and that exchange is no longer valid.

**Cause.** The 2026-07-28 version dropped support for server-initiated requests. It brought in Multi Round-Trip Requests (MRTR) as the replacement, in a breaking change. With MRTR the server replies that it needs input, and the client retries its original request with the input attached. Servers MUST use this pattern for server-to-client requests such as `roots/list`, `sampling/createMessage` and `elicitation/create`.

**Fix.** Answer the client's request with an `InputRequiredResult`. This is a kind of `Result`, so it goes in the JSON-RPC `result` member, and `"resultType": "input_required"` marks the request as unfinished until more input arrives. Its `inputRequests` field (the requests the client must fulfill) and its `requestState` field are both optional.

```json
{
  "jsonrpc": "2.0",
  "id": 1,
  "result": {
    "resultType": "input_required",
    "inputRequests": {
      "github_login": {
        "method": "elicitation/create",
        "params": {
          "mode": "form",
          "message": "Please provide your GitHub username",
          "requestedSchema": {
            "type": "object",
            "properties": { "name": { "type": "string" } },
            "required": ["name"]
          }
        }
      }
    },
    "requestState": "AEAD-protected blob"
  }
}
```

Servers may return this result for `prompts/get`, `resources/read` and `tools/call`, and MUST NOT return it for any other client request.

**Check the client too.** Each request under 2026-07-28 MUST include the required `_meta` fields, and that covers the retry as much as the first call. The request metadata uses keys such as `io.modelcontextprotocol/protocolVersion`, `io.modelcontextprotocol/clientInfo` and `io.modelcontextprotocol/clientCapabilities`.